The dev container for a sheet-music practice coach sets `ANTHROPIC_AUTH_TOKEN` for everyone who opens it. One developer needs to run a single command with her own saved credentials, and she would prefer not to edit the container's configuration or unset anything.

The `ant` CLI, the command-line tool for the Claude API, takes a global `--profile` flag that names the profile to use for that one command. With the latest version of `ant`, the flag takes precedence over both `ANTHROPIC_API_KEY` and `ANTHROPIC_AUTH_TOKEN`, so the container's variable can stay where it is:

```bash
ant models list --profile practice-staging
```

Here `practice-staging` stands for a profile that she has already set up. The precedence is tied to the latest version of `ant`, so she should check that the container's copy is current before relying on it.